Claude models that keep thinking from all prior turns count every retained thinking block as input. Thinking blocks are the parts of an assistant turn that carry Claude's reasoning. On these models, the blocks from previous assistant turns are added to the input token total along with the current assistant turn's thinking. A call to the token counting endpoint (`messages/count_tokens`) with such a model therefore includes that earlier reasoning in `input_tokens`. The rule is model-dependent: where a model keeps only the last turn, the API strips previous blocks and they are not counted.